# Briefing: Domains, Headers and Cookies for Zoom Apps

A number of Zoom Apps SDK failures come from how an app is hosted rather than from its SDK calls. The troubleshooting guide in the Zoom plugin for Claude, published in Anthropic's knowledge-work-plugins repository, covers them as follows.

**Blank panel.** When the app's panel is empty and no errors appear, the app's domain is not in the allowlist. The developer adds it in the Zoom Marketplace under Feature > Add Allow List.

**Fine in a browser, absent in Zoom.** This pattern means the CSP (Content Security Policy) headers are wrong. The missing directive is:

```
frame-ancestors 'self' zoom.us *.zoom.us
```

**Cookies that vanish.** Cookies fail to persist when their settings are wrong, and the required values are:

```
sameSite: 'none', secure: true
```

**CORS errors.** These come from a backend URL mismatch. Either the frontend fetches from the same origin, or CORS is configured.

**Working, then not working.** An app served through a tunnel such as ngrok or cloudflared stops when the tunnel URL changes. Every Marketplace URL that points at the tunnel domain must then be updated, including the home page and the redirect URLs.

**Fine locally, broken after deployment.** The guide's diagnostic workflow asks three questions for this case. Was the domain allowlist updated? Is HTTPS configured? Do cookies use SameSite=None and Secure=true? The first and last questions repeat the allowlist and cookie checks above, now applied to the deployed app.